A bicycle rental chain keeps its fleet list in a desktop program that has no API. The developer has begun drafting separate tool schemas for clicking, typing and capturing the screen.

Claude's computer use tool replaces that drafting. One entry, `{"type": "computer_toolset_20260801"}`, in the `tools` array of a Messages API request gives Claude 17 member tools, and the request needs no beta header. Add a user prompt that calls for desktop interaction:

```python
client = anthropic.Anthropic()

response = client.messages.create(
    model="claude-opus-5-6",
    max_tokens=1024,
    tools=[{"type": "computer_toolset_20260801"}],
    messages=[{"role": "user", "content": "Mark bike 214 as returned in the fleet program."}],
)
```

The example uses the Python SDK. Claude Opus 4.7, Claude Opus 4.6, Claude Sonnet 4.6 and Claude Opus 4.5 support computer use only through `computer_20251124`, which does require a beta header. The toolset isn't currently available in Claude Managed Agents.